Some chains may have their hashes stored without the `0x` prefix, so an empty result does not end a lookup in the TRES Finance plugin's `tres-tx-story` skill for Claude Code. Removing `0x` and retrying is the last resort that the skill gives Claude. An earlier retry comes first: once a search by `identifier` has yielded 0 results, Claude searches on the final 20 characters of the hash using `identifier_Contains`.